**Can I still fetch a project tag key after it's been archived?**

Yes. The Claude beta API's Get Project Tag Key endpoint retrieves one of the organization's tag keys by its ID, and it does so whether the key is archived or not. To see the organization's project tag keys as a collection, use the List Project Tag Keys endpoint, which orders them newest first.

```
GET /v1/organizations/apps/project_tag_keys                        (list, newest first)
GET /v1/organizations/apps/project_tag_keys/{project_tag_key_id}   (one key, archived or not)
```

Both paths sit under `/v1/organizations/apps/`, and the second needs the `project_tag_key_id` of the key you want.